**Q: Can I reuse my generic list of content blocks for a non-beta system message in the new Claude SDK majors, the way I do for user turns?**

No. A non-beta system message takes `TextBlockParam` blocks, not the general content-block type.

- C# v13: `SystemMessageParamContent` holds a string or a list of `TextBlockParam`. A `List<ContentBlockParam>` doesn't convert to it anymore.
- Go v2: `SystemMessageParam.Content` has the type `[]TextBlockParam`.
- Java v3: `addSystemMessage` takes `SystemMessageParam.Content`, whose blocks are `TextBlockParam`, so the `ContentBlockParam.ofText` wrapper goes away:

```java
// Before
builder.addSystemMessageOfBlockParams(List.of(ContentBlockParam.ofText(textBlock)));

// After
builder.addSystemMessageOfBlocks(List.of(textBlock));
```

Beta system messages follow different rules and use a block type of their own.